# What a short `multiagent` argument leaves unsaid

A configuration is defined by what it omits as much as by what it states. Consider a Python call that creates an agent in Claude Managed Agents (beta; Python SDK 1.13.0 or later), where `SYSTEM_PROMPT` is a string saying when to start a workflow run:

```python
agent = client.beta.agents.create(
    name="Contract Reviewer",
    model="claude-opus-5-6",
    system=SYSTEM_PROMPT,
    tools=[{"type": "agent_toolset_20260401",
            "default_config": {"permission_policy": {"type": "auto"}},
            "configs": [{"name": n, "enabled": False} for n in ("web_fetch", "web_search")]}],
    multiagent={"type": "multiagent_20261001", "workflows": {"type": "enabled"}},
)
```

The block mentions one of its three members. At creation the other two take defaults:

| Member | Controls | In this call | Result |
|---|---|---|---|
| `workflows` | dynamic workflows | written out | enabled |
| `subagents` | roster and direct delegation | omitted | enabled |
| `advisor` | an advisor model | omitted | disabled |

The agent can therefore start workflow runs, which are background executions of a program it writes to run many agents in phases. It lists no roster and has no advisor, and runs require neither.

The second row is easy to overlook. An agent with no roster can still delegate directly, because `subagents.inline_agents` defaults to `{"type": "enabled"}` and lets it hand work to agents it defines itself. The roster is optional. Adding `subagents: {"type": "enabled", "predefined_agents": [...]}`, with up to 20 entries, gives the agent existing agents to delegate to as well.

The first row would read "enabled" even if `workflows` were left out, as that is its default on `multiagent_20261001`. The recommended form still states it. Turning workflows off takes an explicit `workflows: {"type": "disabled"}`.

On Amazon Bedrock this type is unavailable, and `multiagent` takes only `coordinator`.